**Exercise: one model for two customers**

*Problem.* A consultancy maintains a single codebase for two customers. The first deploys on Claude Platform on AWS and the second on Microsoft Foundry (hosted on Azure). The code uses per-message effort, the beta Messages API feature that sets a new effort level for later turns through a `system` message with `output_config.effort`. The candidates are Claude Fable 5.1 and Claude Sonnet 5.6. Which one serves both customers?

*Step 1: check Claude Platform on AWS.* It supports eight models in beta: Claude Fable 5.2, Fable 5.1, Opus 5.6, Opus 5.5, Opus 5, Sonnet 5.6, Sonnet 5.5 and Haiku 5.5. Compared with the Claude API, only Claude Mythos 5.2 and Mythos 5.1 are missing. Both candidates pass.

*Step 2: check Foundry hosted on Azure.* Its five models are Claude Opus 5.5, Opus 5, Sonnet 5.6, Sonnet 5.5 and Haiku 5.5. Claude Opus 5.6 and every Fable and Mythos model are left out. Claude Fable 5.1 fails here, on the only listed platform that lacks it.

*Answer.* Claude Sonnet 5.6 serves both customers.

*Variation.* Suppose that the second customer uses Foundry hosted on Anthropic, which covers ten models, and that a third customer arrives on Amazon Bedrock, the three-model offering rather than `bedrock-runtime`. The result reverses. Claude Sonnet 5.6 is supported on the Claude API, Google Cloud, both Foundry hostings, Claude Platform on AWS and `bedrock-runtime`, but not on that Bedrock list. Claude Fable 5.1 covers all three customers.